**Q: For the Canopy build, I figured the agent can just call Playwright's screenshot command straight away, with nothing else running. Is that how it goes?**

No. The Canopy build plan in Anthropic's archived `riv2025-long-horizon-coding-agent-demo` repository marks it as critical that the dev server must be running before Playwright can screenshot the app. The agent starts the server in the background:

```bash
pnpm dev &
```

It then waits for Vite to be ready, looking for "VITE ready" or "Local: http://localhost:6174" in the output. Only after that does it use Playwright to take screenshots of `http://localhost:6174`. If Playwright fails to connect, the plan tells the agent to check that the dev server is actually running.